Ngozi studies kidney development and keeps losing afternoons to the same chore. She hunts for a starting diagram in one browser tab, digs for last spring's lab figure in another, and redraws a whiteboard scribble by hand when neither turns up. She wants to do all three from the chat where she already writes.

The BioRender connector for Claude, also called the BioRender integration, covers each of those jobs. It searches BioRender's library of scientific templates. It finds her own BioRender files and the ones shared with her. It also drafts a new figure from a description, a sketch or a template, so her whiteboard drawing can be a starting point. She needs an active BioRender account and must log in with her BioRender credentials. Searching is free on all BioRender plans, while drafting a figure counts toward her BioRender AI usage.